Calling Claude models and querying enterprise analytics each have a dedicated key, and neither one gives access to compliance data. Model calls use the Claude API key from `platform.claude.com/keys/api-keys`, which starts with `sk-ant-api03-`. The Claude Enterprise Analytics API uses the Analytics API key. When the target is the Compliance API, choose between the two types that do work there: `sk-ant-admin01-...`, the Console Admin API key, and `sk-ant-api01-...`, the Compliance Access Key.